An engineering manager whose team contributes to the Model Context Protocol (MCP) is writing a briefing for her director. The director asks whether the project has a permanent body that is consulted when a decision about project rules is disputed, and whether ordinary community members are represented in the wider organization.

She should describe the MCP Governance Working Group with care. Its charter names two aspirations. Over time, the group aspires to evolve into a standing consultation forum for contested governance decisions. In the longer term, it aspires to support representative community participation in the broader MCP organization. Neither is a role that the group holds today. Her briefing can accurately list its present mission: stewarding governance processes and community values, stewarding the contribution culture, and surfacing community concerns to Core Maintainers in an advisory, non-binding capacity.